**Q: Where does `download_id` come from? I kept looking for it in Claude's browser tool calls and it's never there.**

You create it. With the Claude API's browser use tool (`browser_toolset_20260801`), your application runs the browser, so it assigns each download a non-empty `download_id`, such as `"dl-7"`, and repeats that value in the download's later event.

The ID is needed because downloads are asynchronous and can outlast the call that triggered them. Put `download_started` in the `state_changes` of the `browser_state` block (the block that reports tabs and side effects) on the result of the click or navigation during which the transfer began. Put `download_completed` on the result of whichever later call is running when the file finishes. That call may have nothing to do with the download, a `screenshot` for example, and the shared ID ties the two events together.